**Medkit: simulated patients for doctors in training**

Medkit is a learning tool for medical residents or junior doctors that recreates real-life patient encounters inside a gamified medical clinic. Its creator, Bedirhan Keskin, is an Istanbul-based physician who became a software engineer. He built it with Claude Managed Agents and took first place in Anthropic's Built with Opus 4.7 hackathon. He described the problem this way: "When you're alone in an emergency department with 50 patients waiting and you realize there are cases you never practiced in medical school, you end up practicing them on real patients in real time."

An encounter in Medkit follows the course of a clinical visit. The student takes a medical history from a simulated patient, orders labs, reads imaging, makes a diagnosis and prescribes treatment. When the encounter ends, an agentic grader assesses all of it, using the same published clinical guidelines that a board examiner would use.

Keskin divided the build into four parts, each in its own Claude Code session: the voice engine, content generation, the 3D game layer and the core app. The separation kept each context clean while all four parts advanced at once. He worked almost entirely by voice, an approach summed up as "talk, don't type."

One design choice changed during the hackathon because of Claude. Keskin's first instinct was to self-host the voice engine, and Claude suggested a cloud provider as the faster route. His advice to other builders was to work with Claude as a thought partner, not just a coding agent.

When Anthropic profiled the winners on June 15, 2026, three medical faculties and a pharma company, all based in Istanbul, were set to start running pilots of Medkit in the coming weeks.